Hunting through the admin screen, a developer at a chess-coaching site can't find any way to cancel a credential that ended up in a shared notes document. The site's game-analysis MCP servers connect to Claude through a research preview MCP tunnel in Claude Enterprise, and the tunnel's page shows a **Beta token**.

Nothing is missing from the screen. A Beta token has no **Revoke** option, unlike the setup tokens and connect tokens listed on a tunnel's page. The response to a Beta token that could be exposed is rotation, and an Owner (Owner or Primary Owner) does it, starting from **Organization settings > Tunnels** in claude.ai.

Rotating disconnects the tunnel clients that use the token, so the developer should expect the site's clients to drop. The Owner also contacts the organization's Anthropic account team.